**New here. Is there a fast mode switch for an agent in Claude Managed Agents, and does it cost extra?**

Yes to both. In Claude Managed Agents (beta), start by picking a model that supports fast mode on Managed Agents. Next, pass the agent's `model` field as an object instead of an ID string, and put `speed` in it with the value `"fast"`. In the Python SDK:

```python
agent = client.beta.agents.create(
    name="Coding Assistant",
    model={"id": "claude-opus-5-5", "speed": "fast"},
    system="You are a helpful coding agent.",
)
```

Here the model is `claude-opus-5-5`, and `speed` sits next to `id` inside the `model` object. On cost, fast mode is billed at premium pricing.